**Troubleshooting Sign in with Claude setup (beta)**

**A single-page web app can't call the token endpoint from the browser.** The token endpoint for signing in with Claude has no CORS support. Although the Claude Console lists browsers under **Public client**, a browser-only app should gain a back end and use a confidential client, the type whose server authenticates the app.

**The back end sends its client secret in a Basic authorization header.** That method is unsupported. Put the secret in the request body under `client_secret`, and leave out `client_assertion_type` and `client_assertion`, which it replaces.

**Nobody can find the client secret in the Console.** The value is displayed only once, when you click **Create client secret** on the **Client authentication** tab and follow the prompts. It has to be copied at that moment and stored on the back end, never in source code.

**You're unsure what audience a client assertion needs.** A client assertion is the signed JWT that your identity provider issues to your back end. Save the identity provider and matching settings on the **Client authentication** tab, and an **Expected audience** appears. Compare it with the token's `aud` claim, which must hold exactly that audience.

**One person has ended up with two accounts.** Check whether sign-in has run through two OAuth apps. Every app gets its own `sub` identifier for a given person, so the two sign-ins look like different users. Use one production app throughout the life of the integration. If your product and your connector need different return addresses, register the additional redirect URI on the same app's **Settings** tab.